Hana, a firmware developer, works on a laptop where the administrator limits Claude Desktop to a couple of project directories. She notices that Claude saved a plan somewhere outside those directories and asks whether the restriction has a hole in it.

This is an intended exception. The managed key `allowedWorkspaceFolders` lists the folders that Claude may work in, and Claude Desktop v6.28899.2 (2026-11-19) changed how it treats one extra location. In local Code sessions, Claude can read plans in Claude Code's `plans` folder even though that folder is outside the listed folders. In Plan mode, Claude can also write plans there.

The change was described for local Code sessions, and writing to the `plans` folder was tied to Plan mode. Neither Hana nor her administrator has to add the `plans` folder to the list for Claude to read and write plans in those sessions.